A researcher's agent tries to reach a web service from an OpenShell sandbox and receives `policy_denied`. He wants to know what the agent should look at before it asks for anything. NVIDIA's OpenShell Policy Advisor guide (v0.1.2) opens its workflow with three steps of evidence gathering.

First, the agent reads the denial response body and uses the fields `layer`, `method`, `path`, `host`, `port`, `binary`, `rule_missing` and `detail` as evidence. Second, it fetches the current policy from `/v1/policy/current` on the sandbox-local policy API at `http://policy.local`. Third, if the response body is incomplete, it fetches recent denials from `/v1/denials`. The third step is conditional, while the first two always apply. Drafting comes later in the workflow, where the rule should name the exact host, port and method, the exact binary when known, and the smallest safe path.